**Code review: a request body for a Claude API telemetry destination**

This body was written for `POST /v1/organizations/telemetry_destinations`, which registers an OpenTelemetry destination for an organization.

```json
{
  "endpoint_url": "https://203.0.113.7:4318/v1/traces?team=core",
  "workspaces": { "type": "all" },
  "display_name": "",
  "headers": {
    "authorization": " Bearer example-token",
    "Authorization": "Bearer other-token",
    "content_type": "application/json"
  }
}
```

**The URL.** `endpoint_url` must use `https` with a hostname, so the IP address has to go. Port 4318 breaks the rule that a port, when given, must be 443. Query strings aren't allowed, and neither are fragments or a username and password. The limit on length is 2,048 characters. Remove `/v1/traces` as well, since the Claude API appends it on delivery. A prefix like `/otlp` would be fine, and a collector with another traces path needs `traces.endpoint_url` too.

**The name.** `display_name` is optional, but a name must have 1 to 255 characters. Fill it in or omit it.

**The headers.** `authorization` and `Authorization` differ only in case, which two names can't do. The first value begins with a space, and values can't begin or end with one. `content_type` is rejected as reserved: the check counts `_` as `-`, and names starting with `content-` are refused, as are those starting with `proxy-`, `x-forwarded-` or `anthropic-`, and names such as `host`, `cookie` and `user-agent`. The map allows 20 headers at most, names up to 128 characters, printable ASCII values up to 4,096 characters, and 16,384 bytes for names and values combined.

```json
{
  "endpoint_url": "https://gateway.example.com",
  "workspaces": { "type": "all" },
  "display_name": "Core team collector",
  "headers": { "authorization": "Bearer example-token" }
}
```